A clinic booking team reuses its form models as the schema for Claude's replies. The first request fails with a 400 error mentioning `x-order`, a hint that only the form renderer uses, and nobody recalls typing it into a schema.

In Claude structured outputs, most keywords that aren't part of JSON Schema return a 400 error that names the keyword. A custom `x-order` is one example, and OpenAPI's `nullable` is another. They tend to arrive indirectly, from these places:

- Pydantic's `json_schema_extra`
- Zod's `.meta()`
- ArkType's `.configure()`
- An MCP server's schema that is sent as a strict tool (`strict: true`)

The team can search those spots for the keyword named in the error. It has to be removed from strict tools and raw schemas, whereas the Python and TypeScript helpers for JSON outputs move it into `description`.